`managedMcpServers` is a key in a Claude apps gateway policy's `code` or `cli` block that provides remote MCP (Model Context Protocol) servers to every developer the policy matches. These servers appear alongside the ones developers add themselves. Only `http` and `sse` servers are supported. The key is enforced by the CLI and requires Claude Code v2.1.259 or later on both the gateway server and the clients. Earlier clients ignore it.